Every control in Anthropic's Zero Trust framework for AI agents is bypassed when employees take up large language model tools that IT does not know about or has not approved. For that reason Anthropic singles the practice out as a particular risk when it discusses AI governance. Its guide "Zero Trust for AI agents" refers to this unapproved employee use of LLM tools as Shadow AI.